Context editing is a Claude API feature that provides strategies to manage conversation context automatically. It launched in beta on September 29, 2025, and its initial release cleared older tool results and tool calls when a conversation approached token limits. Anthropic expanded it on October 28, 2025 with thinking block clearing, identified as `clear_thinking_20251015`, which manages thinking blocks automatically.